A startup's technical cofounder has finished a review of his exposed code and tries to feed the results folder into the fix-generating step he uses after his usual security runs. In the Claude Security plugin for Claude Code, the "Suggest patches" option does not take an attack surface analysis folder. The reason is that an analysis writes its own patches.

They are in `attack-surface-patches/`, and `PATCHES.md` is their index. That index says which patches are ready, which are set aside and why, and which may clash. He can skip "Suggest patches" for this run and open `PATCHES.md` to decide what to apply. Because no patch has been tested, he should read each one before applying it, including those marked as ready.